To get a legal team's contract systems, document repositories, and matter data into Claude, Anthropic points to the open Model Context Protocol (MCP). That protocol is the channel through which these three sources of data reach Claude. The Claude for legal teams page at claude.com/solutions/legal lists this capability under the heading "Plugins for your legal data".